**When to parse streamed tool JSON from Claude**

A client that receives JSON in fragments from a streamed Claude API response collects the fragments first and parses afterward, with either the SDK helpers or Pydantic. The signal to parse is the `content_block_stop` event, and the fragments before it are partial JSON strings delivered by `content_block_delta` events. The evaluation set in the Claude Cookbook's retrieval augmented generation (RAG) guide of July 2, 2024 gives this as the way `tool_use` content blocks are streamed.